**Q: So I just created a telemetry destination for our organization, and I'd like to try it out before I call the job done. Does Anthropic's TypeScript SDK have anything for that, or is reading it back the best I can do?**

There is a dedicated method. In the Anthropic TypeScript SDK, `client.organization.telemetryDestinations.test` tests a telemetry destination, and the destination's ID is its only argument:

```ts
const result = await client.organization.telemetryDestinations.test(destinationID);
```

The call sends POST /v1/organizations/telemetry_destinations/{destination_id}/test and returns a `TelemetryDestinationTestResponse`. Reading the destination back is a different operation: `retrieve(destinationID)` is a GET that returns the `TelemetryDestination`, while `test` is a POST to the `/test` path with its own response type.